**File helper functions: step one of the text editor tool**

File helper functions are the routines that read, write and modify files on behalf of the Claude API text editor tool (`str_replace_based_edit_tool`), and writing them is the first implementation step. Three steps follow. Step two is a function that handles Claude's tool calls according to command type. Step three adds security measures such as path validation and permissions checks. Step four processes Claude's responses, extracting the tool calls and handling them.